**A one-sentence goal versus a qualification flowchart**

A flowchart that spelled out each qualification requirement proved less effective for Anthropic's buying agent than a single sentence: "Your goal is to understand customer requirements, qualify prospects, and recommend the best plan". The team that built this inbound sales agent found that describing its purpose beat detailed instructions. Anthropic sales development leader Carl Johnson summed up the finding in September 2026 with the phrase "Give Claude a goal, not rules."